**`events/subscribe` in the GitHub example of MCP Events**

`events/subscribe` starts the end-to-end GitHub example in MCP SEP-3415 (Events extension, created 2026-10-05). The client SDK sends it to a GitHub MCP server:

```
{name: "pull_request.opened", arguments: {repo: "acme/webapp"},
 delivery: {mode: "webhook", url: "https://proxy/.../hooks", secret: "whsec_..."}}
```

The server answers with `{id, refreshBefore, cursor, truncated}`. When a pull request is opened, the server POSTs `{eventId, name, timestamp, data, cursor}` with a Standard Webhooks signature to a forward proxy. The proxy buffers events and serves them to the client over poll or push.